An architecture firm wants its model gateway to total usage per employee for a drawing-review agent. Some sessions are started by staff through single sign-on, and a nightly job starts others with the server API key.

On a self-hosted Claude Managed Agents server, two sources for `inference.headers`, the map of headers added to model calls, describe who created a session:

```yaml
inference:
  headers:
    x-creator: { from: creator_subject }
    x-creator-issuer: { from: creator_issuer }
```

The header names are the firm's choice. `creator_subject` carries the single sign-on subject of the session's creator, and `creator_issuer` carries the `issuer_url` of that person's identity provider. Sessions created with the server API key get fixed values: `server` as the subject and `cma` as the issuer. The nightly job therefore appears under those labels.

Both sources serve metering at the firm's own gateway, not access decisions, and the gateway should remove both headers before forwarding a call.